**Documenting which MCP tools a command relies on**

A Claude Code plugin command that calls MCP (Model Context Protocol) tools should record those tools in the command itself. An Asana command, for instance, names `asana_search_tasks` for finding tasks that match criteria, `asana_create_task` for making a new task with details, and `asana_update_task` for changing an existing task's properties. It also states its prerequisite, namely that the user authenticates to Asana before running it. The tool-usage guide of the mcp-integration skill in Anthropic's plugin-dev toolkit puts this information under the heading `## MCP Tools Used`.